Before signing a cloud contract, a sheet-metal quoting startup wants to know where its chat tool can change Claude's effort mid-conversation while keeping the prompt cache.

The feature is per-message effort, in beta under `mid-conversation-output-config-2026-07-01` for ten models: `claude-fable-5-2`, `claude-fable-5-1`, `claude-mythos-5-2`, `claude-mythos-5-1`, `claude-opus-5-6`, `claude-opus-5-5`, `claude-opus-5`, `claude-sonnet-5-6`, `claude-sonnet-5-5` and `claude-haiku-5-5`.

The beta runs on the Claude API, Amazon Bedrock, Amazon Bedrock (`bedrock-runtime`), Claude Platform on AWS, Claude Models on Google Cloud (Anthropic managed and Google managed) and Microsoft Foundry. Model coverage varies by platform. The Claude API supports all ten, whereas Amazon Bedrock supports only Claude Fable 5.1, Claude Mythos 5.1 and Claude Opus 5.5. Claude Platform on AWS supports eight, leaving out both Mythos models. The startup should therefore confirm its exact model and platform pair. Managed Agents does not offer the feature; a session's effort is set there by overriding the agent's model settings.